**A response from Claude that a UI test harness can load directly**

A test harness that locates buttons in screenshots wants data like this rather than sentences about where things are:

```json
{
  "elements": [
    {"label": "Save", "box": [612, 540, 704, 578]},
    {"label": "Cancel", "box": [720, 540, 812, 578]}
  ]
}
```

The field names here are the developer's own choice; each `box` is an `[x1, y1, x2, y2]` array in pixels. Claude returns JSON of such a shape when the developer supplies a schema for it through structured outputs in the Claude API.